The `memory_store.*` family of Claude Managed Agents webhook events has three members: `memory_store.created`, `memory_store.archived` and `memory_store.deleted`. An `updated` member is left out on purpose, so `memory_store.updated` cannot be subscribed to. These webhooks, which are signed POSTs from Anthropic to your HTTPS endpoint, also stay silent about the individual memories in a store and about their memory versions. Even deleting a store, which cascades to its memories and versions, produces only the single `memory_store.deleted` event. An application that needs per-memory change tracking polls the memory-versions endpoints.